The G2 MCP server on the Claude marketplace offers nine tools. Their names fall into three groups by prefix:

- Two begin with `browse_`: `browse_competitive_intelligence` and `browse_product_buyer_intent`.
- Four begin with `list_`: `list_categories`, `list_my_products`, `list_product_reviews` and `list_products`.
- Three begin with `show_`: `show_category`, `show_product` and `show_product_review`.

All nine appear under the Tools heading of the G2 plugin listing.